**Q: One of our engineers runs Claude Code all day long. On our usage-based Claude Enterprise plan, is she eating into a shared pool and leaving less for the rest of us?**

She isn't, because there is no pool. Usage-based Claude Enterprise plans have no token allowance to divide among team members. Each person's usage is metered and billed to the organization at API rates. Since nothing is allocated in the first place, one person's heavy usage doesn't reduce what's available to anyone else. Her activity does add to the organization's bill, since billing follows actual consumption. If cost predictability is a concern, admins can set spend limits at the organization or user level.